**Team network mapping in Harmonic**

Harmonic, once added to Claude from the Claude marketplace, gives users access to their team's network mapping. Its tool list includes three tools whose names refer to connections or the team network:

```
get_company_user_connections
list_people_in_team_network
list_companies_in_team_network
```

Two of them list entities in the team network, one for people and one for companies.